# Decision guide: server-managed settings or environment variables for cloud telemetry

Claude Code cloud sessions in Anthropic-hosted environments accept their OpenTelemetry configuration (`CLAUDE_CODE_ENABLE_TELEMETRY` plus the `OTEL_*` variables) from either the `env` block of the organization's server-managed settings or a cloud environment's own environment variables. Three questions decide between them.

**Do you need data from Claude Tag channel sessions?**
Choose the environment's variables. They are the route that reaches Claude Tag. Server-managed settings, which Claude Code fetches when it starts wherever they apply, leave Claude Tag sessions unconfigured.

**Should only one environment export?**
Choose the environment's variables again. They affect only the sessions running in that particular environment.

**Does the collector require a credential?**
Choose server-managed settings, and put the entire export there. Two apparent shortcuts fail:

* Placing a collector token in `OTEL_EXPORTER_OTLP_HEADERS` among the environment's variables exposes it, since anyone who uses the environment can read those variables.
* Adding a network secret to the environment doesn't authenticate the export. Claude Code's own telemetry export is among the requests that never receive the secret.

Splitting the configuration also fails. Once a credential is set in server-managed settings, Claude Code removes endpoint variables that were set outside managed settings, so an endpoint left on the environment is dropped.

| Need | Route |
| - | - |
| Claude Tag sessions | Environment variables |
| A single environment | Environment variables |
| Collector with a credential | Server-managed settings, whole export |

The first and last rows conflict: moving an export to server-managed settings for the sake of a credential does not make it apply to Claude Tag sessions.